A company's Explore page in Claude shows each user only the artifacts that the user can already open. Artifacts are things such as dashboards or calculators made by describing them to Claude. Sharing one carries a caveat: when a coworker makes their own version, that version may include the original's files and any saved data the coworker can see. Anthropic therefore advises creators to check what's there before they share.